**Open link and Cancel in an HTML file preview**

Open link and Cancel are the choices Claude Desktop offers for some links that you click in the preview of an HTML file that Claude wrote. It shows the full address and asks first, for example if the address is very long or leads to a Claude page. Open link opens the website, and Cancel keeps you in the file. Other website links open in your browser. This describes the latest version and also applies if your organization deploys Claude Desktop with its own model provider.